Ten links, each no longer than 2,048 characters, is the most a community skill author can give as evidence of where a skill's references were verified. Each link needs an `https://` or `http://` scheme and a hostname, and may include a path; any query string or fragment is removed before the link is shown. Anthropic's legal-builder-hub plugin, in the claude-for-legal repository, applies these limits to the `verified_against` list.

```yaml
verified_against:
  - https://www.ecfr.gov/current/title-16/part-312
```